How do actual results compare with the budget? A portfolio manager can put that question to Claude, which is able to make the comparison, track performance metrics and create reporting in a standardized form. In Claude for Financial Services, Anthropic's solution for financial professionals, this set of tasks is known as portfolio monitoring.